**Our custom role is set to "All generally available", so it should already cover Projects, right? My engineers still can't use them.**

That option alone isn't enough. Claude Code Projects, where Claude takes a stream of tasks in one conversation and starts a thread for each, are in beta. In a Claude Enterprise custom role that uses **All generally available**, you also have to turn on the **Projects** permission.

Open the role at **Organization settings > Roles** (claude.ai/admin-settings/roles) and enable **Projects** in the Chat section. It is one of six permissions that a member on a custom role needs. The others are **Chat**, **Code execution and file creation**, **Chat and Cowork unified**, **Claude Code**, and **Claude Code cloud sessions**.